**Q: I work deep inside a huge monorepo, and Claude Code keeps picking up instructions from CLAUDE.md files higher up that have nothing to do with my package. Can I make it skip them?**

You can, with the `claudeMdExcludes` setting. It takes a list of paths or glob patterns, and Claude Code skips the CLAUDE.md files that match. Large monorepos are the typical case, since ancestor CLAUDE.md files there may hold instructions irrelevant to your work. For example:

```json
{
  "claudeMdExcludes": ["**/monorepo/CLAUDE.md"]
}
```

There is one exception. A managed CLAUDE.md, the file your organization deploys centrally for all users on the machine, can't be excluded with `claudeMdExcludes`.